**Yesterday I set `reply_mode` on a channel through the Claude Tag API. Today it has a different value. Read-only mode was on the whole time. Is this a bug?**

Probably not. Read-only mode, which makes claude.ai and Slack refuse certain manual changes, still lets some through, and `reply_mode` is one of them. When someone makes an allowed change after your API call, their value replaces yours because the later change wins. Values set through the API aren't protected from allowed manual changes.

The exposure is wider when read-only mode is off: people can then replace any setting and any Bundle attachment. The Claude Tag API is a beta for Claude Enterprise organizations only.